Finding the setup that gives the best quality-per-dollar and quality-per-second for a task means testing an eval across models and across inference parameters such as extended thinking and effort, and checking that the eval itself is free of reliability issues. Showing how Claude Code can handle both the audit and the sweep through a SKILL is the stated goal of Anthropic's Code with Claude workshop called "Picking the Right Model".